**Q: Half my team uses Claude Platform on AWS and half uses Claude Models on Google Cloud (Anthropic managed). Everyone just works through the Claude Managed Agents quickstart as written, right?**

Not as written. The quickstart for the Claude Managed Agents beta is built around the Claude API, both in its setup steps and in its examples. Each half of your team should follow the setup steps for its own platform in place of the quickstart's.

The AWS group completes the setup steps for Claude Platform on AWS and then reads how to make requests on that platform. The Google Cloud group does the same for Claude Models on Google Cloud (Anthropic managed). After that, both groups can return to the quickstart's examples, which have to be adapted to each platform.